**Q: Suppose my latency target turns out to be unreachable. Would `/claude-api latency-optimize` nudge my cost cap up a bit to hit it?**

Never on its own. Relaxing a cost or quality limit is your decision. When a target can't be met within the limits you chose for your Claude application, or little can be gained inside them, the subcommand says so plainly and shows what loosening each limit would buy. You might see the gain from moving to "Up to double today's cost" and, separately, the gain from allowing a quality drop. Those figures are measured where the testing budget allowed it, and anything unmeasured is labeled an estimate. Check which label each number carries before you change a limit.